Nursing student Adaeze uses Claude for Android all day for study timers, schedule checks, and lunch spots. She is curious what each request draws on from her phone.

Claude accesses only the data necessary for each specific request. "Start a 25-minute study timer" touches no personal data, since alarms and timers are created directly with the device's standard functions. "What meetings do I have tomorrow?" uses calendar event details, which Claude reads to check availability and create or modify events. Her current location is used only when relevant, as in "What restaurants are near me?"; Team and Enterprise plan members can't use the location tool at this time.

Data in Health Connect, Android's health platform, is read only when a question requires it and she has granted permission. Health features are in beta on Pro, Max, and Ultra plans, for US users on Android 14 or later.